A consistent user experience is the reason some parts of the `templates/viewer.html` template never change between artworks. That consistency does not extend to the art: no two pieces are supposed to share an algorithm or a parameter set, and whatever is not fixed should carry the piece's unique vision. This division between a stable interface and original generative content is how the algorithmic-art skill, a set of p5.js art instructions for Claude in anthropics/skills, explains its template.